**Incident review: a Helm-deployed MCP tunnel in Claude Enterprise lost its CA**

*What happened.* An MCP tunnel on Kubernetes, installed with Helm as `mcp-tunnel`, had been working when an engineer ran setup again with a new setup token. Afterward an Owner opened the tunnel from **Organization settings > Tunnels** in claude.ai and found an extra certificate authority (CA) under **Certificates**.

*Cause.* When an install has worked before and setup adds a CA, the CA that the install stored was lost. The remedy is to adopt the new CA from the cluster, with OpenSSL 3.

*Repair.* The engineer moved to an empty directory first, because the export replaces any `ca.crt` in the current one. Both certificates come from the `mcp-tunnel` Secret: `ca.crt` is the CA and `tls.crt` is the proxy's server certificate.

```bash
kubectl -n mcp-tunnel get secret mcp-tunnel -o jsonpath='{.data.ca\.crt}' | base64 -d > ca.crt
kubectl -n mcp-tunnel get secret mcp-tunnel -o jsonpath='{.data.tls\.crt}' | base64 -d |
  openssl verify -no-CApath -no-CAstore -CAfile ca.crt &&
  kubectl -n mcp-tunnel rollout restart deployment/mcp-tunnel &&
  kubectl -n mcp-tunnel rollout status deployment/mcp-tunnel
```

Verification printed `OK`, so the `&&` chain went on to restart the deployment. Any other result would have meant stopping and revoking nothing. The Owner matched the install's CA fingerprint to the added CA, and the team held the tool call test until every old pod was gone.

*Cleanup.* Once the test passed, the old CA was handled through the "Revoke an unused certificate" procedure. The Owner revoked the install's remaining setup token under **Setup tokens**, and the engineer deleted the `tunnel-setup` Secret.

*For other teams.* An install with a different name substitutes it for `mcp-tunnel`. Argo CD and `kubectl apply` installs follow the Helm steps where their tool has none of its own. Research preview tunnels need release 3.0.0 or later for this procedure.